**Turning off every configured hook, managed ones included**

An administrator who needs all configured Claude Code hooks stopped, even the organization's own managed hooks, sets `disableAllHooks` to `true` in managed settings. No other settings file has that reach over managed hooks. Applications built on the Agent SDK are treated differently: on Claude Code v2.1.242 or later, the hooks that the SDK registers in process go on running despite the managed value.